**Briefing: the Code with Claude session "Stop babysitting your agents"**

"Stop babysitting your agents" is a Code with Claude session with its own page on claude.com, at this address:

`https://claude.com/code-with-claude/session/tyo-stop-babysitting-your-agents`

**Description.** The page describes the session in two sentences: "Stop babysitting your AI and start orchestrating it. A walkthrough of the workflows Claude Code engineers use to get the most out of the agent."

**Format.** The session is billed as a walkthrough.

**Subject.** What it walks through is a set of workflows, meaning ways of working with the agent. The page attributes these workflows to a particular group, Claude Code engineers, who use them in their own work with the agent.

**Purpose of the workflows.** According to the session page, Claude Code engineers use the workflows "to get the most out of the agent."

**Framing.** The description opens with an instruction in two parts. The first part tells the reader to stop babysitting an AI, and the second tells the reader to start orchestrating it. The session's name carries the first part of that instruction, with "your agents" where the description has "your AI."